`settings.instructions` holds the instructions for Claude in a Slack channel set up for Claude Tag. The `anthropic_beta_claude_tag_slack_channel` data source in the Anthropic Terraform provider (public beta) exposes it as a read-only string. Instructions add up across settings levels: the text of every level that sets instructions is joined, with the broadest level first.

```hcl
output "instructions" {
  value = data.anthropic_beta_claude_tag_slack_channel.example.settings.instructions
}
```